A burst of requests in Slack can outpace the rate at which Claude takes them in at a given moment, and Claude Tag then fails to start a session for one of them. A pause of a few seconds followed by another mention of Claude is the remedy. The sender can recognize this case by the reply in the thread, which says "That message didn't get through to Claude."